One person says "spreadsheet", another says "tabular data", and a third mentions an `.xlsx` file. An Agent Skill for Excel work covers all of them by listing each wording where it states its triggers:

```yaml
description: Analyze Excel spreadsheets, create pivot tables, generate charts. Use when analyzing Excel files, spreadsheets, tabular data, or .xlsx files.
```

A Skill for Git can list the requests it serves in the same way:

```yaml
description: Generate descriptive commit messages by analyzing git diffs. Use when the user asks for help writing commit messages or reviewing staged changes.
```

The file types and requests in these "Use when" sentences are the key terms that an effective `description` gives Claude for Skill selection.